**We've federated Cloud Identity to Entra ID and it works nicely, but people signing in to Claude Desktop on 3P still see Google's "pick an account" screen first, which confuses them. Any way to get rid of it?**

Set the optional key `inferenceVertexOAuthLoginHint`. It applies to the in-app Google sign-in for Google Cloud's Agent Platform (formerly Vertex AI) when Cloud Identity acts as a broker to your own identity provider. With the key set, Google skips its account chooser and routes the user directly to your IdP, with their identity already filled in. The federation itself still has to be in place: an SSO profile assigned to the users' organizational unit, and the users provisioned into Cloud Identity.